**AWS Amplify plugin (Claude marketplace)**

AWS Amplify is a plugin listed on the Claude marketplace at claude.com/marketplace/plugins/aws-amplify. Its listing describes it as a plugin for deploying and hosting websites and web apps on AWS with AWS Amplify Gen 3. Gen 3 is not the only version it handles: the listing adds that the plugin also covers existing Amplify Gen 2 projects.